Hana is reviewing permissions before her robotics team switches on Claude Code sessions in a self-hosted environment. She has trimmed the runners' cloud role and wonders whether the review is finished.

With the self-hosted Agent Proxy (public beta), the runners' identity is only one of the identities that sessions can use. Her list also needs the proxy's own cloud identity, the credentials saved in Claude Tag bundles (which allow the hosts sessions need, with a credential where a host requires sign-in), and the credentials in the proxy's secrets file.

Each of these must have limited rights. Hana applies one test to all of them: does it give a session any route to the machines, disks, snapshots, VM images, or secrets of the proxy, of other runners, or of the orchestrator that starts on-demand runners? Any right that provides such a route has to be removed.